A request from Claude reaches a private Model Context Protocol (MCP) server over a connection that was opened from inside the organization's network. It arrives encrypted, is handed on still encrypted, and is then decrypted and sent to the route that matches its hostname; the reply retraces those steps. In a Claude Enterprise MCP tunnel, the component that holds the outbound connection with a connect token is `tunnel-client`, and the one that decrypts and routes is `mcp-proxy`.